**Q: Where do closures live in the Zoom Contact Center API, and what ID do I pass to change one?**

Closures are part of the Operating Hours tag, and the object you create and change is called a closure set, identified by `closureSetId`. On `/contact_center/closures`, GET lists closures (`listClosures`) and POST creates a closure set (`closuresSetCreate`). On `/contact_center/closures/{closureSetId}`, GET gets the set (`getAClosureSet`), PATCH updates it (`closureSetUpdate`) and DELETE deletes it (`closureSetDelete`).

```
PATCH https://api.zoom.us/v2/contact_center/closures/{closureSetId}
```

Watch the spelling of the operation IDs: the create operation begins with the plural `closures`, while the update and delete operations begin with the singular `closure`.